The file `~/.claude/plugins/config/claude-for-legal/ai-governance-legal/CLAUDE.md` is written from inputs that include a user's AI policy and a reference impact assessment. It comes out of an interview in which the Claude marketplace plugin AI Governance Legal learns how that user practices AI governance. The skill that conducts this interview and writes the file is named cold-start-interview.